A personal-finance startup has two slow, costly Claude workloads. Users upload a long annual budget and chat about it for dozens of turns under lengthy instructions. Separately, an internal agent fixes spreadsheet-import scripts by running a tool, editing code, and running it again.

Both are cases that Claude prompt caching is suited to. For conversational agents, it lowers cost and latency in extended conversations, especially those with long instructions or uploaded documents. For agentic tool use with many tool calls and iterative code changes, each step typically needs a new API call that repeats earlier content, so resuming from a cached prefix improves performance.

On the Messages API caching is opt-in. A top-level `"cache_control": {"type": "ephemeral"}` enables automatic caching, which moves the breakpoint forward as the history grows. On Managed Agents caching is always on, with a 5-minute lifetime by default.